**Swapping the engine behind "Fern"**

Members of a coworking chain have booked rooms through a helper called Fern for two years, and the name is printed on door signs. The developer is rebuilding Fern on Claude Managed Agents (in beta). Marketing wants to mention Claude, but worries that doing so means renaming the helper and reprinting every sign.

No rename is needed. Among the wordings that Anthropic allows partners is "{YourAgentName} Powered by Claude", intended for a partner that has an existing agent name. The developer fills in the placeholder and sets the chat header to "Fern Powered by Claude".

The credit itself is a choice, since Claude branding is optional for partners, so the door signs can keep saying only "Fern". Either way, the booking app should keep its own branding and not appear to be an Anthropic product.